On Claude Platform on AWS, Archive a Dream is sent as a SigV4-signed POST to a regional host, using AWS credentials and an `anthropic-workspace-id` header. It permanently hides a `completed`, `failed`, or `canceled` dream, an asynchronous job that reorganizes a memory store, from the default list. The Dreams API is in research preview.

```bash
curl https://aws-external-anthropic.$AWS_REGION.api.aws/v1/dreams/$DREAM_ID/archive \
    -X POST \
    -H 'anthropic-version: 2026-10-21' \
    -H 'anthropic-beta: dreaming-2026-04-21' \
    --aws-sigv4 "aws:amz:$AWS_REGION:aws-external-anthropic" \
    --user "$AWS_ACCESS_KEY_ID:$AWS_SECRET_ACCESS_KEY" \
    -H "x-amz-security-token: $AWS_SESSION_TOKEN" \
    -H "anthropic-workspace-id: $ANTHROPIC_AWS_WORKSPACE_ID"
```